**Q: Hobby developer here. My recipe app is built around Apple's Foundation Models framework and I'd like Claude answering the harder prompts. Do I have to write my own adapter for the framework?**

No adapter is needed, because Anthropic provides one: Claude for Foundation Models. It is a Swift package, currently in beta, that adds a conformance to the framework's `LanguageModel` protocol on Claude's behalf. That conformance is what lets the framework treat Claude as a server-side language model, one that answers from the Claude API instead of running on the device. The repository is `https://github.com/anthropics/ClaudeForFoundationModels`. The package is built against the server-side language model API that Apple introduced in the OS 27 betas, so its APIs might change while the beta lasts.